Automatic retry behavior in the Anthropic SDK covers `429` errors from Claude fast mode, the option enabled by `speed: "fast"`. No extra code is needed: the SDK pauses for the delay named in the `retry-after` header and sends the request again, doing so up to two times by default. The pause for a fast mode rate limit is typically short, since those limits replenish tokens continuously, and the request succeeds once capacity is available.